**`UnsupportedProtocolVersionError` in MCP**

`UnsupportedProtocolVersionError` is the response that a Model Context Protocol (MCP) server gives, in version `2026-07-28`, when it does not support the protocol version a request declares. The error lists the versions that the server does support. With that list, the client can retry the request using a mutually supported version. If no such version exists, the client can surface an error to the user.